**Q: I shared my Claude Science chat with a teammate on Monday and kept working. He says he can't see anything I did afterward. Isn't a shared chat live?**

It isn't live. Sharing a chat gives teammates a view-only copy of the conversation up to that point, so later messages aren't included until you add them. To bring the copy up to date, click **Share** in the chat, then click **Update**. If your teammate continues the shared chat, he keeps a copy of its messages and files.